**I assume Binder Gauntlet's design tools run on our own hardware and the cluster jobs don't need internet access. True? And if so, what does reach the model?**

True. According to the Binder Gauntlet guide in Anthropic's anthropics/life-sciences repository, the design and prediction tools run on your own machine or cluster and make no network calls once their weights are in place. On a cluster, the jobs need no egress. The session does send three kinds of material to the model, under your organisation's program terms: your prompts, the files Claude opens or writes, and any job output Claude reads. Those files include target files, `TOOLS.md` (the file telling Claude how to call each tool), job scripts, result tables, the report and the dossier.